**`api/agent_config.py` in the entertainment example**

`api/agent_config.py` holds the two agent configs of the entertainment example (ACME Tickets) in anthropics/commerce-agents, covering the storefront agent and the merchant portal agent. The configs turn disclosures on and analysis off. They use `domain_rules` for venue naming and account values, and they list the fee lines and face value in `protected_fields`.